Justifying the price target, running scenario analysis and, only if material, updating the DCF/comps are the tasks of an earnings update's valuation pages (8-10). The two pages before them, the thesis update, set out what has changed, the risks and catalysts, and the investment recommendation. Both lists belong to the report structure reference in the earnings command of the equity-research plugin in Anthropic's anthropics/financial-services repository.